Priya maintains a support-ticket bot built on the Claude Agent SDK. Her error log holds a mix of exceptions, and she wants to know which ones share a root before she starts debugging.

Several Agent SDK errors fall into four problem areas: startup of the Claude Code CLI (the command-line program the SDK runs), exit of that CLI process, large tool calls and results, and structured outputs. The symptoms in this group are `CLINotFoundError`, `CLIConnectionError`, `ProcessError`, `Claude Code process exited with code N`, `Claude Code returned an error result`, `CLIJSONDecodeError`, and a `structured_output` value that is `None`.

The SDK's troubleshooting guide keys these entries to the exact error text, each with a cause and a fix, so Priya searches by message. Symptoms tied to a feature, such as a hook not firing, belong instead to that feature's own troubleshooting section.